**Pre-launch checklist: a Claude API agent that thinks and calls tools**

Run through these items before shipping code that sends both `thinking` and `tools` in a Messages API request. The combination is supported and lets Claude reason about which tool to choose and what its output means, but it comes with two constraints: one on `tool_choice` and one on `thinking` blocks.

**1. Identify the thinking mode.** Adaptive thinking is `thinking: {"type": "adaptive"}`, where Claude decides when and how much to think. Manual extended thinking is the legacy `thinking: {"type": "enabled", "budget_tokens": N}`.

**2. In manual mode, check `tool_choice`.** Exactly two values are supported there: `{"type": "auto"}`, which applies by default, and `{"type": "none"}`. Forced tool use, meaning a request that obliges Claude to call a tool, is not available.

**3. If a step must force a call, use adaptive mode and check the model.** Adaptive thinking accepts forced tool use, apart from the models named under "Forcing tool use" in the Claude documentation.

**4. Expect no reasoning on forced calls.** On a model that accepts one, the forced call bypasses thinking. The tool call is the first thing in the response and no `thinking` block is present, so a parser must not depend on finding one.

**5. Return the last assistant message whole.** The request that delivers tool results has to contain that message's `thinking` blocks. In the Anthropic Python SDK, reuse the response content as it arrived:

```python
messages.append({"role": "assistant", "content": response.content})
```

This line preserves whatever thinking came back, and it works equally well when none did.